At noon, the administrator of a comic book price guide disabled scripted multi-agent jobs on the server. At one o'clock, a job that began that morning was still working through issue listings, and she suspected the setting had been ignored.

It can be in effect all the same. On self-hosted Claude Managed Agents, turning off dynamic workflows (beta) with `enabled: false` under `workflows:` in the settings file leaves open workflow runs alone. A workflow run is the background execution of a script that an agent wrote to start many agents, and an open one continues until it finishes or someone ends it.

She can let the job complete, or stop it with the server's `cma-server sched -config /etc/cma-server/config.yaml` command: `runs` lists open runs with their IDs, `end-run <session-id> <run-id>` ends one, and `end-run <session-id> --all` ends all of a session's runs. Ended runs cannot be resumed.